A developer who wants a Claude model that can reason before it answers has choices in five families. Opus offers `claude-opus-5-6`, `claude-opus-5-5`, `claude-opus-5`, `claude-opus-4-8`, `claude-opus-4-7`, `claude-opus-4-6` and `claude-opus-4-5-20251101`. Sonnet offers `claude-sonnet-5-6`, `claude-sonnet-5-5`, `claude-sonnet-5` and `claude-sonnet-4-6`. Haiku has `claude-haiku-5-5` and `claude-haiku-4-5-20251001`. Fable has `claude-fable-5-2`, `claude-fable-5-1` and `claude-fable-5`. Mythos has `claude-mythos-5-2`, `claude-mythos-5-1`, `claude-mythos-5` and `claude-mythos-preview`. All of them support the Claude API's thinking feature.